### Workaround when the project filter refuses my project?

**Q:** Okay, so the Compliance API won't take my classic project in `project_ids[]`, and another of our projects has far more than 5,000 sessions. Is there any other way to see which remote sessions belong to them?

**A:** Yes, one method covers both. Every remote (cloud) session in Claude's Compliance API names its project in `claude_project_id`. Call `GET /v1/compliance/apps/sessions/remote` without `project_ids[]` and match on that field yourself. In Python, with `sessions` holding the sessions you listed and `wanted_ids` a set of project IDs:

```python
matches = [s for s in sessions if s.get("claude_project_id") in wanted_ids]
```

One warning: the list without `project_ids[]` leaves out some sessions, so your matches may not be every session in the project.